**Q: I run IT security and someone forwarded me "Claude on Google Cloud: Monitoring and Securing Agents at Scale". What problem is it actually trying to address for people like me?**

That Anthropic and Google Cloud webinar poses two questions for security and IT teams. The first is about control: how do you enforce what an agent is allowed to do? The second is about accountability after the fact: how do you trace and audit what the agent actually did?

Its description gives three reasons these questions now come up. Autonomous agents can take actions across systems, they can make decisions without manual human review, and they can operate at scale. The session is presented as a technical one on answering both questions in production.